# Exercises: tool calls and integrations in Claude Managed Agents

Each exercise concerns an agent config in Claude Managed Agents, where a permission policy determines how tool calls are cleared to run.

**Exercise 1.** The prebuilt toolset's `default_config` contains `permission_policy: {type: auto}`. Name the three things that can happen to a call.

*Answer.* The server makes the decision per call. It runs a call it considers safe, denies one that is high-risk, and pauses one it is unable to judge.

**Exercise 2.** A team lead insists on seeing every `bash` call before it executes. Is `auto` enough?

*Answer.* No, because `auto` runs calls judged safe without waiting for anyone. Keep `auto` as the toolset default and put `always_ask` on `bash`, the tool that needs a person's review first.

**Exercise 3.** The agent has to post to Slack. A colleague proposes writing a custom tool. What is the better fit, and what does it imply?

*Answer.* An MCP server, which is how third-party services like Slack, GitHub or Linear are reached. It implies a credential to provide at session kickoff, in the way that Linear MCP needs a Linear API token.

**Exercise 4.** Which policy should that server's `mcp_toolset` have?

*Answer.* Its default, `always_ask`; the recommended setup leaves it unchanged.

**Exercise 5.** The agent needs a value that only the team's own application can compute. What now?

*Answer.* This is the case custom tools are reserved for. The config declares a name, a description and an input schema, and the application's own handler code responds to the calls.